Recovering skills that a person uploaded and never shared is still possible after they are removed from a Claude Team or Enterprise organization, because those skills remain on the person's account. The condition is that the person is added back to the organization using the same email address. The skills then show up again under Customize > Skills, available for that person to download.